The owner of a price comparison site shows offers from other shops and sends visitors away to buy; she never takes payment. She asks whether a shopping assistant can work without a basket. The interview in `/scaffold-commerce-agent` (commerce-builder Claude Code plugin, repository anthropics/commerce-agents) calls this choice the posture and distinguishes three. A single store is the default. A marketplace is one where third parties author the listings. A referral surface lists other sellers' offers and hands the customer off to buy, owning no cart, payment, or order lifecycle.

Her site is a referral surface. In the interview's question about backend systems, those systems are marked absent, meaning that the business has none, and this removes `checkout` along with the cart. The handoff to the seller is the deployment's own presentation extension.